# Lab exercise: a Python function that labels Compliance API actors

**Goal.** Given one entry from the Compliance API Activity Feed, already parsed into a Python dict, return its actor type, an identifier, and a client address where one exists.

**Background.** `actor` is a discriminated union: its `type` value tells you which other fields are present, so branch on it before reading anything else.

```python
ID_FIELD = {
    "user_actor": "user_id",
    "api_actor": "api_key_id",
    "admin_api_key_actor": "admin_api_key_id",
    "unauthenticated_user_actor": "unauthenticated_email_address",
    "scim_directory_sync_actor": "directory_id",
    "system_actor": "service",
}

def label(activity):
    actor = activity["actor"]
    kind = actor["type"]
    field = ID_FIELD.get(kind)
    ident = actor.get(field) if field else None
    return kind, ident, actor.get("ip_address")
```

**Step 1.** Feed it the first four types. These list `ip_address` and `user_agent` among their key fields; `user_actor` also has `email_address`.

**Step 2.** Feed it a `scim_directory_sync_actor`. This type means an identity provider such as Okta, Microsoft Entra ID, or JumpCloud pushed a change through SCIM directory sync. Extend the output with `workos_event_id` and `idp_connection_type`, and allow the latter to be null; sample values are `OktaSCIMV2` and `AzureSCIMV2`.

**Step 3.** Confirm that `anthropic_actor`, the seventh listed type, returns no identifier and raises nothing.

**Step 4.** Invent an actor type and an activity `type`, and add a stray field. The function should pass the new values through and ignore the extra field, which keeps an integration working when new activity types ship.

**Step 5.** Handle `0.0.0.0`. On `platform_memory_store_created`, `platform_memory_created`, `platform_memory_updated`, and `platform_memory_deleted` it means no client address was recorded. Report it as missing, and draw no conclusion about whether the user or Anthropic acted.